Retrieving a whole thread, searching mail, checking attendees' free/busy times, and moving or flagging messages all reach beyond the single item on screen. In Claude for Outlook, Anthropic's Outlook add-in, those mailbox-wide and calendar-wide jobs are made as calls from the browser, with an access token that Anthropic never receives because it stays in the browser's MSAL cache. The interface behind them is Microsoft Graph. Reading only the open email or event takes a separate path, which is Office.js.